A new hire at a logistics startup can push and pull the company repository from his laptop without trouble. When he asks Claude Code for a cloud review of that repository, it tells him that no account is connected:

```
Ultrareview clones <owner>/<repo> in the cloud with the GitHub account connected to your Claude account, and none is connected
```

Ultrareview is Claude Code's review, started with `/ultrareview` or `/code-review ultra`. It clones the repository in the cloud, and for that clone it uses the GitHub account connected to the user's Claude account. That link is what he lacks, whatever his laptop can reach. He connects his GitHub account to his Claude account and starts the review again. The connected account also has to be able to see the repository, and a different message, `Your connected GitHub account can't see <owner>/<repo>`, covers that case.